A construction firm tracks every cost against a work breakdown structure (WBS) code, and its project controller has been hand-sorting Claude spend into those codes from memory.

Spend by project, a beta feature for eligible Claude Enterprise organizations, addresses this. The firm adds project tags, such as a WBS code (a law firm might use a client-matter number), and views spend by tag in Organization settings > Usage > Spend by project.

The controller should know the limits before relying on it. Project tags only work inside projects, so work done outside a project isn't tagged, and not every Claude product is covered. Tag names and values are visible to all users in the organization. The amounts shown may not match the invoice, so they shouldn't be treated as billing totals.